Whether an approved brief exists decides which of two skills in Anthropic's small-business plugin handles a social media request. An owner with no brief who says "I need to post more" or "what should we post" is asking about day-to-day posting, which goes to social-content-engine because that skill owns the standing calendar. An owner who points at an approved brief and says "execute the campaign" or "turn this brief into posts" wants a single campaign built in one run, and the skill for that is canva-creator.